# Questions and Answers: Commands, Plans and Screen Readers in Claude Code 2.1.336

Anthropic's changelog for Claude Code 2.1.336 marks many VS Code extension entries as applying "in the new look", its name for one of the extension's two interfaces; the other is the old look. The answers below keep that condition wherever the changelog states it.

**What changed in the Slash commands dialog?**
Three things changed, all in the new look. Each command now says what it does, `/skills` puts skills first in the list, and `/help` opens the dialog.

**How does a user get the plan tab back?**
The plan title restores it in the new look. While the plan is waiting for approval, the restored tab comes with comments.

**What was improved for screen reader users?**
There were two improvements. In VoiceOver, the announcement "Ready for your input." had cut off Claude's last reply, and it no longer does. Separately, the new look stopped repeating an agent's state, which it had been saying twice.

**Are both screen reader improvements tied to the new look?**
The changelog attaches that condition only to the repeated agent state. It lists the VoiceOver improvement without naming a look.

**Which of these changes need the new look?**
The Slash commands dialog improvements, the plan title behavior and the single announcement of an agent's state are all described for the new look.